An organization on a Team or Enterprise plan may want its people to share access to Claude through one common identity, with administrators configuring what that identity can access. Among the Claude Code integrations, the one built for this is Claude Tag, under which `@Claude` acts as the shared identity of the organization.